At an architecture studio, the IT lead, Hana, keeps a spreadsheet of Claude project files that are due for removal. She has been recording file titles such as "Old site survey", and now she wonders what a deletion script needs in order to point at the right file.

For the Compliance API's Delete project document endpoint in the Claude API, the answer is the document's ID. The endpoint takes one path parameter, `document_id`, which is a string. Its value is a tagged ID, such as `claude_proj_doc_abc123`. With that example value, the DELETE request goes to this path:

```
/v1/compliance/apps/projects/documents/claude_proj_doc_abc123
```

Hana adds a column for the tagged ID to her spreadsheet and has the script read from it. She reviews that column carefully, since each call hard-deletes the named project document permanently.